**I need my pipeline review from Claude Cowork to be quick to skim, but I also need an actual write-up for my manager. How do I ask for both?**

Two phrases in the prompt handle it. First, cap the length per deal with wording like "say why in one line each." That keeps the at-risk section scannable, so meeting time is spent on the deals that need attention and not on reading paragraphs. Second, ask for a "manager-ready review doc." That tells Claude Cowork to write the narrative around the scores as well as the data, which is the part you would otherwise type up Sunday night. Together:

```
Flag the at-risk deals and say why in one line each, then write the manager-ready review doc for our Monday pipeline meeting.
```